Two sample headlines fall short of the 3–5 examples that work best in a few-shot prompt, which steers output by demonstration. The developer can hand the pair to a current Claude model (Claude 4.6 and later models and Claude Haiku 4.5 are included) and request more built on them. The same model can also be asked to judge the set on two qualities, relevance and diversity. One request can cover both:

```text
Evaluate these headline examples for relevance and diversity, then generate two more based on them.
```